A customer has reported that a checkout form looks broken in Firefox, and Amara, a frontend developer, wants Claude to look at it. The browser tool she connected to Claude Code keeps opening Chrome, where the form looks fine.

That is the default behavior of the Playwright MCP server, the local Model Context Protocol server that gives Claude a browser: it drives whichever Chrome is already installed on the machine. To use another browser, she appends `--browser` and the browser name after `@playwright/mcp@latest` in the start command. She removes her existing entry and adds it again with the option:

```bash
claude mcp remove playwright
claude mcp add playwright -- npx -y @playwright/mcp@latest --browser firefox
```

The option comes after the `--` separator, so it is part of the command Claude Code runs to start the server.